**npm or CDN: Two Ways to Load the Zoom Video SDK for Web**

The Zoom Video SDK for Web, a JavaScript library for custom browser video sessions, can be added to a project as an npm package or as a script from Zoom's CDN. The `video-sdk/web` skill in the partner-built Zoom plugin, kept in Anthropic's knowledge-work-plugins repository, recommends npm and describes extra care for the CDN route.

*npm (recommended).* Install the package and import its default export, which is named `ZoomVideo` in code:

```bash
npm install @zoom/videosdk
```

```javascript
import ZoomVideo from '@zoom/videosdk';
```

*CDN script.* The two routes differ first in naming. The CDN build exports `WebVideoSDK`, not `ZoomVideo`, so code has to take the `default` property to get the familiar object:

```javascript
const ZoomVideo = WebVideoSDK.default;
```

They also differ in how loading can fail. The script is served from `source.zoom.us`, and the skill warns that some networks and ad blockers can block that domain. If loads are flaky, the first step is to allowlist the domain in your environment. A mirror or self-hosted copy comes second, and only under two conditions: it is permitted for your use case, and you can keep versions in sync. The skill's example downloads version 2.3.12 and loads the local file in place of the CDN copy:

```bash
curl "https://source.zoom.us/videosdk/zoom-video-2.3.12.min.js" -o public/js/zoom-video-sdk.min.js
```

```html
<script src="js/zoom-video-sdk.min.js"></script>
```